The marketing coordinator of a gym chain wants to announce a new class to prospective members, and she worries about a message going out to more people than she intended. Her contacts sit in Supersei, a sales CRM, which she has linked to Claude with the Supersei CRM connector. The connector gives marketing users three steps. She first asks Claude to preview the audience, meaning the group of people who would receive the message. Claude then prepares the WhatsApp or email campaign as a draft. The campaign launches only after she confirms the exact count. This matches what the connector's marketplace listing says about bulk actions in general: they are prepared as drafts and need a confirmed count.